To keep members of a Claude Team or Enterprise organization from making or uploading their own skills and from adding their own plugins, an Owner turns off one setting under **Policy** in **Organization settings**. Doing so also clears the plugin options out of members' **Add** menu. Its name depends on the layout: **User-created skills** on the **Policy** tab of **Plugins & skills**, or **Members can create plugins** where **Policy** is a standalone page. Developers in the Claude Code command line are restricted through managed settings, which play the equivalent part there.